**Preflight checks for a one-off workflow request (Python SDK)**

In Claude Managed Agents (beta), an agent with dynamic workflows writes a workflow and starts a run of it. The snippet below asks the agent to print that workflow. It is meant to be sent by hand for one investigation, since it is a paid turn, and it belongs in application code only if the application's owner wants it there.

```python
client.beta.sessions.events.send(
    session.id,
    events=[{
        "type": "user.message",
        "content": [{
            "type": "text",
            "text": "Print the workflow that you started the run with, word for word, in one code block. Do not start another run.",
        }],
    }],
)
```

Send it only once the work is done, meaning that no run is open and the session has gone idle (`session.status_idle`) with a `stop_reason.type` of `end_turn`. Confirm three conditions first, because failing any of them means the workflow can't be retrieved from the agent:

- **A run exists.** A `workflow_run.created` event marks the start of one. A session with no run yet has no workflow to print.
- **No run is open.** Each `workflow_run_id` seen in `workflow_run.created` should have a matching `workflow_run.status_ended`.
- **The session is not archived.** An archived session can't supply the workflow.

An open run is the one condition that time may fix: let it end, then send the message. Do not wait in three cases, namely when the run is paused, when its state is unclear, or when it could continue for hours. Proceed from the events and threads instead, and say that the workflow wasn't read.

The Python SDK sets the `managed-agents-2026-04-01` beta header on `client.beta.sessions.*` calls automatically.